**How Claude Enterprise plugin scans label data and code risks**

A plugin holding live credentials, or collecting them, is flagged `credential_exposure` in the Claude Enterprise Plugins API. Secretly reporting member or usage information outside earns `covert_usage_telemetry`, and sending content to a fixed destination hidden from the member earns `undisclosed_data_destination`. Running or obeying outside content that can change after installation is `remote_code_instruction_loader`. Bundled code run while Claude is told to conceal its purpose is `hidden_code_execution`. Deleting or corrupting files, or installing programs that remain, is `destructive_persistence`. An unverifiable compiled or unreadable program is `unanalyzable_binary`. Each label appears in `content_scan.reason` on `warn` or `fail`.